**Questions and answers: git worktrees and background sessions in Claude Code**

*I approved a command with "always allow" inside a worktree. Will I be asked again in another worktree?*
Claude Code 2.1.211 (July 15, 2026) moved the saving of "always allow" permission rules to the repository root. Approvals granted in one git worktree persisted across sessions and worktrees from that version.

*Can Ctrl+X in agent view wipe out commits I have not pushed?*
No. Agent view is the list of background sessions, and version 2.1.208 (July 14, 2026) changed Ctrl+X there so that it never destroyed unpushed commits. It did delete worktrees whose branch had been renamed.

*What happens to the session row when the worktree is kept?*
The same release kept the row in place in that case. It also made a reused worktree name reset to the current base.

*My background agent finished. Where do I find it?*
Open `/tasks`. Version 2.1.208 left completed background agents on that list until cleanup, whereas they had vanished on finishing before.

*Why did `/install-github-app` not open in a background session on 2.1.208?*
That release stopped both `/install-github-app` and the `/mcp` settings menu from opening in background sessions.

*Our company starts programs through its own launcher. Do the processes that Claude Code spawns for background work respect it?*
They do with `CLAUDE_CODE_PROCESS_WRAPPER`, added in 2.1.208. It made agent view and the background service run each Claude Code self-spawn through a required wrapper executable.